The Miro plugin for Claude Code works from board URLs. A user can point Claude at any Miro board URL, and Claude can then read both the structure of the board and its content. From there it can summarize the board, turn it into polished deliverables, or generate working code from the designs that the board holds.